A language school wants its Linux listening bot to sit in on classes silently, with no camera but with audio connected. Amara, the school's developer, finds the controls in the Zoom Video SDK for Linux inside `ZoomVideoSDKSessionContext`, the struct given to `joinSession`. Its `videoOption` member is a `ZoomVideoSDKVideoOption`, whose bool `localVideoOn` starts the session with video on. Its `audioOption` member is a `ZoomVideoSDKAudioOption`, with `connect` to connect to audio and `mute` to start muted. Since connecting and muting are separate bools, Amara can connect the bot while keeping it muted from the start. The field names match the Linux API reference in the partner-built Zoom plugin's video-sdk skill.

```cpp
void quietJoin(ZoomVideoSDKSessionContext& ctx) {
    ctx.videoOption.localVideoOn = false;
    ctx.audioOption.connect = true;
    ctx.audioOption.mute = true;
}
```